**Q: I'm in-house counsel. I take it I shouldn't send the cease-and-desist triage memo from the ip-legal plugin to our insurer as is?**

You have it right. When the user's role is lawyer or legal professional, the cease-desist skill in Anthropic's claude-for-legal ip-legal plugin marks the triage memo as attorney-client and/or work-product material, since it records a first-pass merit read and response posture on an adverse assertion. The privilege block that the skill inserts says: "Do not forward, attach to an insurance tender without scrubbing, or share with counterparty." It also says to store the memo with privileged matter material and to mark it per house privilege conventions.